# How to change an in-process MCP tool policy during a TypeScript Agent SDK session

A tool policy is an entry that names one tool of an in-process MCP server and requires approval for its calls or denies them. Policies need Agent SDK v0.3.301 or later and Claude Code v2.1.301 or later.

**1. Set the starting policy.** Create the server with `createSdkMcpServer()`, spread the result under `mcpServers`, and place the policy list on that object. The `tools` option of `createSdkMcpServer()` is the wrong place, since it accepts tool definitions and not policy entries. Here `deleteRecord` is a tool defined with `tool()` under the name `delete_record`:

```typescript
const records = createSdkMcpServer({ name: "records", tools: [deleteRecord] });

const mcpServers = {
  records: {
    ...records,
    tools: [{ name: "delete_record", permission_policy: "always_ask" as const }]
  }
};
```

**2. Build the replacement config.** The `tools` value determines the outcome:

```typescript
// Entries: these replace the current policies
const denied = {
  ...records,
  tools: [{ name: "delete_record", permission_policy: "always_deny" as const }]
};

// Empty list: every policy on the server is cleared
const cleared = { ...records, tools: [] };

// No tools key: the current policies stay
const unchanged = { ...records };
```

A list with entries is a replacement and not an addition, so repeat any policy that should remain in force. Lifting all policies takes the empty list, because leaving out the key changes nothing.

**3. Pass the config to `setMcpServers()`.** Put your other in-process servers in the same call, along with any server that a previous `setMcpServers()` call added. Servers of those two kinds are disconnected if the call omits them.

**4. Expect the change on the next call.** The new `tools` value governs from the next time Claude calls one of that server's tools.